An asset manager is buying a strip mall and suspects that the seller's tenant schedule does not match what the tenants actually signed. She has the schedule, the leases, the loan agreement and the property's operating statement, and she wants them compared and checked before closing.

The `deal-review` component of CREparser Deal Review, a plugin in the Claude marketplace, covers these tasks. It uses the plugin's `cre_*` tools to review commercial real estate deal documents. Its listed jobs include abstracting leases and loan agreements, which means summarizing their terms; reviewing rent rolls and tying them out against leases; and checking T12s, the operating statements. The tie-out answers her main worry, because it compares the rent roll, the seller's tenant schedule, with the leases themselves. The T12 check addresses the operating statement, and loan abstraction addresses the loan agreement.